Zocks, the Claude-powered AI assistant for financial advisors, is available to buy through the Claude Marketplace. An organization that has an existing Anthropic commitment can apply that commitment to Zocks. The Zocks listing also invites prospective buyers to contact the team to find the right purchasing path for their organization.